A GitHub connection on claude.ai is tied to the Claude organization in which you made it, as far as the developer portal for Anthropic's directory is concerned. When you submit a plugin, the portal uses the GitHub account connected in the organization you're submitting from, and asks GitHub whether that account can push to the plugin's repository. A connection made in another Claude organization doesn't carry over to this one.